**My tracing subclass only measures time and returns the result untouched. Surely that can't change what Claude is allowed to try?**

It does. What matters to the SDK's beta browser toolset (Python and TypeScript) is that `execute` is overridden, however little the override does. Even this counts:

```python
class TracedBrowser(MyBrowser):
    def execute(self, context, name, input):
        return super().execute(context, name, input)
```

The SDK now regards every member, meaning every browser action, as implemented, and Claude is offered each member that's on by default. If `MyBrowser`, your own driver, serves just three members, `TracedBrowser` advertises actions it has no way to perform. Turn those off with `configs` before you use the subclass.